**Design note: keeping users informed in a terminal agent on Claude Fable 5.1**

Our pair-programming tool runs Claude Fable 5.1 through the Claude API and collapses command output to a few lines. This note records three decisions about what the user sees.

**Status line.** We set `display: "updates"` in the `thinking` configuration, a beta option that requires the header `thinking-display-updates-2026-08-18`. Every non-empty `thinking` block becomes a status line. The alternative, `display: "summarized"`, also delivers the progress updates but adds summarized reasoning, which a status line doesn't need.

**Standing instruction.** A person works alongside the agent, so the system prompt says when to write and what to include:

```text
Before you start, say in a line what you're about to do; brief updates while you work help the user follow along. Close with a short recap that stands on its own — what you found, what you did, and what's next — so a reader who only sees the last message has the full picture.
```

**Hidden output.** Unless told otherwise, Claude Fable 5.1 might run a command to "show" the user something our interface never displays. Whenever we return collapsed tool output, we follow it with a turn-scoped system message. This is a beta feature: a `role: "system"` entry in `messages` with `clear_at: "next_user_message"`, enabled by the header `mid-conversation-system-clear-at-2026-08-21`. Its text:

```text
Only you see that command's output — the user's terminal shows at most a few lines of it. If the user needs to read any of it, put it in your reply.
```

The harness keeps conversation history append-only and never edits earlier turns between requests. That practice is the remedy when Claude Fable 5.1 requests fail with `bound to a different conversation`.